# Migration Checklist: A TypeScript Service Leaving Amazon Bedrock

This checklist covers moving a TypeScript service that calls Claude from Amazon Bedrock to Claude Platform on AWS.

**1. Confirm that the move is warranted.** The two offerings coexist, so neither forces you off the other. Claude Platform on AWS fits when you need AWS-native IAM and billing together with full Anthropic API parity. If the service relies on Bedrock's own ecosystem, Bedrock remains the right home and the checklist ends here.

**2. Record what changes.** On Bedrock, AWS runs the service as a partner, release schedules vary, and the features are a subset. On Claude Platform on AWS, Anthropic is the operator.

**3. Install the package.**

```bash
npm install @anthropic-ai/aws-sdk
```

**4. Set the two required values.** Provide `AWS_REGION` and `ANTHROPIC_AWS_WORKSPACE_ID`. The workspace ID routes requests to your Claude workspace. Neither value has a default fallback.

**5. Construct the client.**

```typescript
import AnthropicAws from "@anthropic-ai/aws-sdk";

const client = new AnthropicAws();
```

**6. Replace every model ID.** Search code and configuration for model strings starting with `anthropic.`, which is Bedrock's prefix. Claude Platform on AWS takes the first-party strings with no provider prefix, for example `claude-sonnet-5-6` or `claude-opus-5-6`.

**7. Write call sites in first-party style.** Once built, the `AnthropicAws` client behaves like the first-party `Anthropic()` client. Messages go through `client.messages.create(...)`, and beta session calls go through `client.beta.sessions.*`, always with the bare model IDs from step 6.